**Q: Which SSM parameters hold agent state in riv2025-long-horizon-coding-agent-demo?**

Three AWS SSM parameters are listed in the ONBOARDING.md of Anthropic's archived repository anthropics/riv2025-long-horizon-coding-agent-demo, and the coding agent reads and writes state through them:

- `/claude-code/current-issue` holds the number of the GitHub issue that is currently being built.
- `/claude-code/session-id` holds the ID of the active session, a session being a single agent run.
- `/claude-code/infra/deploy-state` holds the deployment status JSON that comes from the CDK workflow.

These parameters form one part of the interface of the harness, the system that runs the agent, which has no HTTP endpoints of its own.